**Comparison: two methods for getting figures out of a PDF**

REFERENCE.md, the advanced reference of the pdf skill in Anthropic's anthropics/skills repository, offers two ways to extract figures and images. They differ in speed and in how finished they are.

| | Method 1: pdfimages | Method 2: pypdfium2 with image processing |
|---|---|---|
| Form | One shell command | A Python function |
| Approach | Extracts the images in the file | Renders each page and looks for non-white regions |
| Status | Labeled the fastest | Labeled as simplified |

The first method uses `pdfimages`, a poppler-utils command, and pulls out every image at original quality:

```bash
pdfimages -all document.pdf images/img
```

The second relies on pypdfium2, a Python binding for PDFium, Chromium's PDF library. Each page is rendered at scale 3.0, converted to a PIL image and then a NumPy array, and masked wherever a pixel is not white:

```python
import pypdfium2 as pdfium
from PIL import Image
import numpy as np

def extract_figures(pdf_path, output_dir):
    pdf = pdfium.PdfDocument(pdf_path)

    for page_num, page in enumerate(pdf):
        bitmap = page.render(scale=3.0)
        img = bitmap.to_pil()
        img_array = np.array(img)
        mask = np.any(img_array != [255, 255, 255], axis=2)
```

The function stops at the mask. Finding contours, extracting bounding boxes and saving the detected figures are left unimplemented, and a comment in the reference warns that a real implementation would need more sophisticated detection.

The performance tips in the same reference point toward the first method, stating that `pdfimages` is much faster than rendering pages. They add a rule on resolution: keep it low for previews and use high resolution for final output.